**Practice problems: matching a need to a Claude Managed Agents option**

Claude Managed Agents (beta) can run an agent's tools in an Anthropic-run cloud environment or in a self-hosted sandbox, where your own worker program executes bash and file tool calls on your machines.

**Problem 1.** Name the needs that a self-hosted sandbox fits.

*Solution.* There are three. The agent works on data that can't leave your network, it must reach internal services that aren't publicly routable, or its tools must run under your organization's own compliance and audit controls, on hosts that you configure, log and audit. One limit applies throughout: whatever a tool returns to the model still arrives at the Anthropic-operated Managed Agents service.

**Problem 2.** An agent on the Claude API needs a private MCP server that fronts the company wiki. Must the team leave its cloud environment?

*Solution.* No. Anthropic opens MCP connections, not the worker, so an MCP tunnel is the tool for this, and it works with both environment types. Tunnels are in research preview, need an access request, and are available only on the Claude API.

**Problem 3.** Which option stores session history on your infrastructure?

*Solution.* Self-hosted Claude Managed Agents does. You run the entire service and store agents, sessions and session history yourself. By default, each model request still carries the conversation history and tool results to Anthropic. Your Anthropic account team handles access requests.

**Problem 4.** Does zero data retention (ZDR) apply?

*Solution.* Managed Agents isn't eligible, except for self-hosted Managed Agents under Legacy ZDR. Sessions are stateful resources, and a transcript persists until you delete it.